Lena leads a backend team whose endpoint conventions already exist as skills in Claude Code. She has been pasting those conventions into her endpoint-writing helper's prompt so that it knows them from its first step.

The `skills` field in a custom subagent's frontmatter replaces the pasting. It is a YAML list of skill names:

```yaml
---
name: api-developer
description: Implement API endpoints following team conventions
skills:
  - api-conventions
  - error-handling-patterns
---

Implement API endpoints. Follow the conventions and patterns from the preloaded skills.
```

At startup, Claude Code injects the full content of each listed skill into the subagent's context, so the subagent has the domain knowledge without discovering and loading skills during execution. Preloading covers up to the first 32 distinct names in the list. Skills that set `disable-model-invocation: true` can't be preloaded.